Sending users through a browser redirect to authorize a Zoom App is something the Zoom plugin's zoom-apps-sdk skill advises only for the first installation from the Marketplace. In other cases the skill prefers a flow that skips the redirect, which it regards as giving the best user experience. That flow is called In-Client OAuth, and a Zoom App starts it with the Zoom Apps SDK method `zoomSdk.authorize()`.